**`managed-mcp.json` locations**

`managed-mcp.json` is the file an administrator deploys to fix the MCP servers that Claude Code uses, and Claude Code looks for it at a system path that depends on the platform. Linux and WSL share one location.

| Platform | Path |
| :- | :- |
| macOS | `/Library/Application Support/ClaudeCode/managed-mcp.json` |
| Linux and WSL | `/etc/claude-code/managed-mcp.json` |
| Windows | `C:\Program Files\ClaudeCode\managed-mcp.json` |

Writing the file to these paths takes administrator privileges.